**Briefing: Windsor.ai for Paid Media for a business with several brands**

This briefing is for an in-house marketing team that runs ads for more than one brand and is considering the Windsor.ai for Paid Media plugin for Claude. It covers two analyst components and two commands.

**The two analysts.** The plugin includes `paid-media-analyst` and `portfolio-analyst`, which differ in breadth. The first serves one business or one client in Windsor.ai and is intended for multi-step performance work across that business's ad platforms. The second repeats a single Windsor.ai review over many accounts at once. Those accounts can be every brand, site, location or market of one business, or every client of an agency. Its output has one row for each client or brand, with flags, so a team with several brands receives a row for each of them.

**Comparing platforms.** The `/compare-channels` command breaks results down by ad platform. It reports spend, conversions, cost per conversion and ROAS, which stands for return on ad spend, and it measures the current period against the previous one.

**Cleaning up Google Ads searches.** The `/search-terms` command is specific to Google Ads. It finds the search terms that spend money without converting and pushes them as negative keywords, which are terms that keep ads from showing for matching searches. The push happens only after the user confirms, so someone on the team has to give that confirmation before the terms are added.